Ten minutes remain before a commuter student's train arrives, and she wants a short round focused on what she missed last time. The flashcards skill in the law-student plugin (anthropics/claude-for-legal) has a `--session <n>` mode that runs a focused session of N cards. She can say "let's do 5 cards on Contracts" or run:

```
/law-student:session Contracts 5 --flashcards
```

The skill loads `study-plan.yaml` if that file exists and reads `session_history`, the record of earlier sessions, for the subject. It orders cards by priority: those previously marked wrong come first, then due cards, then new cards. The five cards run one at a time through the `--drill` flow, in which she sees the question, answers, sees the rule and assesses herself.